**Does a spend limit increase request in the Claude API carry any information about the member's actual limit and spending?**

It can, in `spend_summary`. This field of the `SpendLimitIncreaseRequest` object is either a `SpendSummary` or `null`. A `SpendSummary` is the per-member effective-limit report row from `GET /spend_limits/effective`.

The row has nine fields: `actor`, `amount`, `auto_raise`, `currency`, `period`, `period_to_date_spend`, `scope`, `source` and `spend_limit_id`. For your question, the two to look at first are `amount`, the member's effective limit, and `period_to_date_spend`, what the member has spent so far in the current period. Both are strings in the minor unit of `currency`, which is cents for USD. Since the whole field may be `null`, test for that before reading any of its parts.